**We run Anthropic SDK tracing in `metadata_only` mode, so the conversation ID stays out of the export and I can use the user's email address for it, right?**

No. The content mode controls whether prompts and responses appear in OpenTelemetry spans, but it doesn't hide the conversation ID. The Anthropic SDK exports `conversation_id`, the option that links several calls into one conversation, under `metadata_only` as well as under `content`. The value is written to `gen_ai.conversation.id` either way. An email address is personal data, and the ID must contain neither personal data nor secrets. Use an identifier that carries neither, along the lines of `conv_42`.